**Q: I want to write my own chatbot in TypeScript that can use MCP servers. What do I need installed? I'm on Node 20.**

You need to upgrade Node first. The TypeScript version of the Model Context Protocol (MCP) "Build an MCP client" tutorial, in its 2026-07-28 edition, requires Node.js 24 or higher. It walks you through an LLM-powered chatbot client that connects to MCP servers, which matches your goal.

The full list of requirements is short:

- A macOS, Windows or Linux computer
- Node.js 24 or higher
- The latest version of `npm`
- The TypeScript MCP SDK 2.0.0 or higher

The SDK version is a firm requirement, so check it if you have an older copy from an earlier project. You will also need an Anthropic API key from the Claude Console, because the chatbot sends queries to Claude.